**Q: I heard the Claude API skill can tune my setup automatically. Will it start burning money the moment I run it?**

No. You're thinking of the `hillclimb` command in the Claude API skill, which runs an automated search over a workload's configuration against an evaluation set. In Anthropic's runs on the tau2-bench retail benchmark, the changes it tried were effort level, model choice and prompt edits. Before it spends anything, `hillclimb` asks four questions, presents a plan, and waits for your approval. In Anthropic's first search, the last of those questions began: `One pass over the full set is 114 cases x 1 rep on claude-opus-5, roughly 22 minutes.` That search's plan left the user simulator, grader, caching, temperature and tasks unchanged.